**The docs page for self-hosted Claude Managed Agents just shows me a note about requesting access. Is there a signup toggle I'm missing?** A colleague on another team says their company account can already see it.

Access to self-hosted Claude Managed Agents is requested by contacting your Anthropic account team. Your colleague's remark points to a second possibility, though. If you're a member of a Claude Console organization that already has access, sign in to the Claude Console at https://platform.claude.com, switch to that organization, and reload the page. If none of the organizations you belong to has access yet, the request goes through your Anthropic account team.